This command clears a stored setup token out of a Helm install of a Claude Enterprise MCP tunnel:

```bash
kubectl -n mcp-tunnel delete secret tunnel-setup
```

It removes the Secret and does nothing to the token itself, which stays usable for adding or revoking a certificate authority (CA) until an Owner revokes it or it expires. Don't remove the install's `certificates.setupTokenSecret` value afterward, since later upgrades and syncs work without the Secret. Docker Compose installs skip both the Secret and the command.